**Front-end dev here. Will shoppers have to read a product comparison as paragraphs of chat, or leave the conversation to see their cart?**

Neither is necessary. The shopping agent in Claude for commerce, the open-source blueprint for building commerce agents on Claude, presents its key content as UI components rendered in the conversation. Five things are shown this way: products, comparisons, plans, order status, and the cart. A plan is a coordinated set of items toward a goal such as a trip, an event, or a room. A customer comparing finalists sees a comparison component, and one asking about an earlier purchase can see an order status component, all inside your app where the agent lives.